**Why does Claude never add fields that aren't in my schema?**

*I'm using structured outputs on the Claude API to pull product attributes. I assumed Claude would include any extra attributes it noticed, but I only get the ones I declared. Is there a switch for that?*

No switch exists. Structured outputs, the feature that makes Claude's output follow a JSON Schema, require `additionalProperties` to be `false` on objects, and any other value returns a 400 error. The keys you list are therefore the only keys Claude can return. Name every key you want, either under `properties` in a raw schema or as a field of the class or schema you hand to the SDK. For keys you can't predict, switch to an array whose items each hold a `key` and a `value`.